**Q: I have an agent, an environment and a vault already created. What does the single Java call look like that ties them together with one GitHub repository in Claude Managed Agents?**

With those three objects in hand, one beta session-create request in the Anthropic Java SDK does it:

```java
var session = client.beta().sessions().create(SessionCreateParams.builder()
    .agent(agent.id())
    .environmentId(environment.id())
    .asyncTools(BetaManagedAgentsSessionAsyncToolsEnabledParams.builder().build())
    .addVaultId(vault.id())
    .addResource(BetaManagedAgentsGitHubRepositoryResourceParams.builder()
        .url("https://github.com/org/repo")
        .mountPath("/workspace/repo")
        .authorizationToken("ghp_your_github_token")
        .build())
    .build());
```

The agent and environment are passed by ID, and the vault supplies the GitHub MCP credential. `.addResource(...)` mounts the repository as a session resource, taking its URL, the path where it is mounted, and its GitHub token. Agents are persistent, so reuse the stored agent ID here and keep `agents().create` out of the request path.